A footwear brand's social media manager keeps getting edited photos in which the woman looks slightly unlike the original. Her prompts carefully list the hair, makeup, earrings and sneaker color.

According to the `quickdesign` skill, which teaches Claude the `quickdesign` media CLI, re-describing a person, wardrobe or product already shown in a reference image competes with the visual anchor and causes drift. Labels such as `@Image1` and `@Image2` point to the passed photos, so prose should cover only what is new. The skill's example, for a `nano-banana-2` edit:

```
Edit @Image1: change pose to iPhone mirror selfie. Add a white ribbed
tank top + oversized baggy jeans. Sneakers matching @Image2 visible at
the bottom of the frame. Keep face, hair, makeup, jewelry, and
lighting unchanged from @Image1.
```

The new pose and clothes get words; the face and sneakers are left to the references.